**Deployments: who runs, where, with what prompt and when**

A deployment in Claude Managed Agents (beta, header `managed-agents-2026-04-01`) fires sessions for recurring work. Its required `agent` accepts the same shapes as on CreateSession, and its required `environment_id` names the environment. `initial_events` supplies the opening events. The `schedule` object has `type: "cron"`, an `expression` and a `timezone`.

```json
{
  "name": "Weekly compliance scan",
  "agent": "agent_abc123",
  "environment_id": "env_abc123",
  "initial_events": [
    { "type": "user.message", "content": [{ "type": "text", "text": "Run the weekly compliance scan." }] }
  ],
  "schedule": { "type": "cron", "expression": "0 20 * * 5", "timezone": "America/New_York" }
}
```